An engineer at a game studio wants an agent that triages crash reports, with the agent server, its database and its sandboxes all running on the studio's own machines. She is ready to start a prototype and needs to know whom to ask first.

The product that she wants is self-hosted Claude Managed Agents, in which the customer runs the server, the database and the sandboxes. Access to it is by request, and the request goes to the studio's Anthropic account team.

One check can save her the message. A Claude Console organization that she belongs to may already have access. In that case she signs in to the Claude Console at https://platform.claude.com, switches to that organization, and reloads the page about self-hosted Claude Managed Agents that she was reading.